`default` is the permission mode a Claude Agent SDK app begins in on Claude Code v2.1.302 or later, provided nothing else chooses a mode. A permission mode is the global control over how Claude uses tools. Two things override this starting point: the app setting a mode itself (with `permission_mode` in Python or `permissionMode` in TypeScript), or a `permissions.defaultMode` value that the app gets from its settings files.